An administrator running Claude Desktop in third-party mode can have idle chats removed automatically, along with their files, once they have gone a set number of days without activity. Any period from 1 to 3,650 days is allowed, and projects and memory are left in place. Nothing is deleted when no period is configured or when the value is unreadable, and outside third-party mode the setting does not apply. The managed-configuration key is the integer `chatSessionRetentionDays` ("Chat retention period"), supported from version 1.52386.0.